**What does the claude-for-legal classification skill say can happen if we misclassify someone?**

The warning appears in the gate text of the `worker-classification` skill, in the employment-legal plugin of Anthropic's claude-for-legal repository. That text is shown to users whose Role is Non-lawyer before a final recommendation is given. It says that classifying a worker has legal consequences, and that misclassification exposes the company to back wages, taxes, benefits, penalties and private-action risk. The skill adds that misclassification is strict-liability "in several states," without naming those states in the warning. Right after the warning, Claude asks whether the classification call has been reviewed with an attorney.